**I'm cautious about automation. Suppose I add an unlisted tool to the canva-creator campaign flow through `build-connector`. I assume it still has to wait for my sign-off like everything else?**

Yes. In the canva-creator skill of Anthropic's Small Business plugin, a tool connected through the `build-connector` skill becomes one more optional connector once the connection exists, and the same approval gates apply to it. Approval gates are the rules that keep the owner in control of a campaign: each of the skill's stages needs explicit owner approval, the posting calendar must be approved before any designs are generated, and HubSpot posts are staged as `SCHEDULED` so the owner controls go-live. Arriving through `build-connector` gives the new tool no exemption from those gates.